If a GitHub Actions job receives no identity token to exchange for Claude API access, check whether it asked for one. Tokens go only to jobs that request them explicitly, and Workload Identity Federation depends on having one. The fix takes a repository where you are able to edit workflow files and grant the permission. Add these lines at the workflow level or at the job level:

```yaml
permissions:
  id-token: write
  contents: read
```

The entry that matters for the token is `id-token: write`, shown here alongside `contents: read`.